Kwame, who handles cost reporting for a games studio, is building an inventory of the spending caps his team manages with Anthropic. For each one he needs a stable identifier, the date it was set up and the date it last changed.

The `anthropic_beta_spend_limit` resource in the Anthropic Terraform provider (public beta) exposes all three as read-only attributes. `id` is the unique tagged ID of the spend limit and has the form `spl_...`. `created_at` is the RFC 3339 datetime at which the limit was created, and `updated_at` is the RFC 3339 datetime at which it was last modified. None of them is written in configuration.

The spend limit's ID is also what `terraform import` takes to bring an existing limit under Terraform:

```shell
terraform import anthropic_beta_spend_limit.example_beta_spend_limit '<spend_limit_id>'
```